**Q: Locking down outbound traffic for our Claude apps gateway. Which STS host does role assumption need, and can it be the FIPS one?**

For an Amazon Bedrock upstream with `assume_role`, the gateway calls the regional STS endpoint, `sts.<region>.amazonaws.com`, and its network must reach that host. If STS is unreachable, the gateway logs the error and tries the next listed upstream.

To use the FIPS endpoint for STS, set `AWS_USE_FIPS_ENDPOINT=true` in the gateway's environment rather than `use_fips_endpoint` in an AWS config file. That variable doesn't move model requests, which reach the FIPS endpoint through the upstream's `base_url` field set to `https://bedrock-runtime-fips.<region>.amazonaws.com`. The `assume_role` key needs a gateway running Claude Code v2.1.281 or later.